**What a cache-marked tool result actually saves**

A user asks about the weather in Paris, Claude replies with a thinking block and a `tool_use` block, and the application sends everything back with a `tool_result` marked for caching. Four items go into the cache: the question, the earlier thinking block, the tool call and the tool result. The new thinking and text that Claude produces in answer are not among them. This follows from how Claude API prompt caching works: each request caches its request content, and its response is excluded.